Connecting AI agents to the live web is the stated purpose of one connector in the Claude marketplace on claude.com. Its listing says the connection is made "with vertically-tuned search, extraction, mapping, and crawling", which makes four capabilities in total. The connector described this way is Nimble, and the wording is the listing's own claim.